`chart-generation`, a skill in the Better Stack plugin for Claude, is described in the plugin's listing as a complete reference for chart types, units and settings on Better Stack dashboards. The listing also fixes its place in the workflow: it is loaded right before charts are created, after the queries have been built with the query skills.